Comments like `// 529 means busy` are piling up in the Go code of a command-line tool that writes commit messages with the Claude API. The maintainer would prefer branches that explain themselves to new contributors.

The Go SDK offers the `.Type()` method for this. It returns the API error type string, a name such as `"overloaded_error"`, and serves as an alternative to switching on the numeric `StatusCode`. All non-2xx responses arrive as `*anthropic.Error`, so the error is unwrapped first:

```go
var apierr *anthropic.Error
if errors.As(err, &apierr) {
    switch apierr.Type() {
    case "rate_limit_error":
        // HTTP 429
    case "overloaded_error":
        // HTTP 529
    }
}
```

In Go it is a method call with parentheses and a capital T, unlike the `.type` property in Python, TypeScript, Ruby and PHP. When `errors.As` returns false, the failure is a transport-level error and there is no `apierr` to inspect.